**Q: I'm new to this. I opened the Claude Cookbook memory and context management notebook, and I can't work out where my Anthropic API key is supposed to go. Do I paste it into a cell?**

A: The key belongs in a `.env` file, a small file of environment variables that sits in the notebook's directory. Create it by copying the example file:

```bash
cp .env.example .env
```

Next, edit `.env` and add your `ANTHROPIC_API_KEY`, which you get from https://console.anthropic.com/. The Python notebook picks up the file with `load_dotenv()` from the `python-dotenv` package:

```python
from dotenv import load_dotenv

# Load environment variables
load_dotenv()
```

The notebook flags creating this file as important, and its setup cell stops with an error when no API key is found.